# Troubleshooting: login screens and auth messages in Claude Code behind an LLM gateway

These entries apply when Claude Code is configured to send requests through your organization's LLM gateway, the service that forwards them to a model provider. Keep the gateway log open, because `Not logged in` has two different causes and the log separates them.

**The "Sign in to your organization's gateway" screen, or `You are not signed in to your organization's gateway`**
The gateway uses company sign-in, which requires Claude Code v2.1.347 or later. Sign in with your company account: press Enter on the screen, or run `/login` if a session is already open.

**Some other login screen, or `Not logged in` with no new entry in the gateway log**
Claude Code isn't using a gateway credential at all. Confirm that the settings file or the variables arrived on this machine.

**`Please run /login · API Error: 401`, `Not logged in` or `Invalid API key`, with a `401` in the gateway log**
A request reached the gateway and authentication failed somewhere. Find out which system wrote the `401`:

- If the gateway wrote it, correct the developer key or the header that carries it.
- If it came from `api.anthropic.com` or from your provider's endpoint, correct the provider credential that the gateway holds.

**A one-time prompt to approve the key in `ANTHROPIC_API_KEY`**
Check which key the variable holds. Approve the prompt if the value is the developer key for a gateway that reads the `x-api-key` header.